# Why a batch submission returns no Claude answers at first

Code that submits a group of Messages requests to Claude for batch processing should not expect the model's replies at submission time. Submission creates a batch, and each request is then handled on its own in the background. The application checks the status by polling and collects results after every request has finished processing. This three-step flow is how the Message Batches API operates.